An engineer at a hotel chain draws a pie chart of security controls, one slice per `rating`, from the Compliance API's Security posture results endpoint (`GET /v1/compliance/organizations/{organization_id}/security_posture`). Managers read green as "configured correctly" and gray as "nothing to look at". Each entry's `status`, which gives the reason for its result, shows why those readings are too simple.

The `passed` rating takes in every control with an accepted risk in effect, so the chart should single out `failed_check_accepted_risk` and `attested_accepted_risk`. In the first of these, the automatic check actually fails. The `not_attested` rating includes `attestation_not_enabled` entries, which nobody can attest to and which the Security posture page displays as Descriptive. The `descriptive` rating can conceal a control that could not be read, marked `not_evaluated`. Splitting each slice by `status` makes these cases visible to the managers.